**Can I report a timeout to Claude's redirect URI?**

*When our saved copy of Claude's authorization request gets too old during connector sign-up, I planned to redirect back with an error so Claude can show something. Reasonable?*

That redirect won't be accepted. In sign-up from a connector with Claude (beta), Claude refuses the redirect when your server saved Claude's request more than 30 minutes earlier. The right response is no redirect at all: stay on your own site and ask the person to connect again from Claude.

To detect this, save the current time alongside Claude's request when it arrives at your authorization endpoint, and compare it before you redirect. Keeping any sign-up steps short helps people finish within the 30 minutes.